**Q: My understanding is that the LSEG Financial Analytics Plugin just exposes LSEG's tools, and I still call them one by one. Is that right?**

No, the plugin is built to avoid that. The LSEG Financial Analytics Plugin, in Anthropic's anthropics/financial-services repository, packages LSEG's financial analytics MCP (Model Context Protocol) tools into 8 high-level workflows for common financial analysis tasks. Each workflow is run as a command, and each command orchestrates 4-5 tools into a cohesive analysis. Running `/analyze-fx-carry`, for example, stitches together several tool calls to evaluate a carry trade with spot, forwards, vol surface and historical context.